# Worked Example: Choosing and Judging One Prompt Change for a Claude App

This hypothetical round comes from hill-climbing a Claude-powered app, the loop of editing the app and re-running a fixed eval (`/claude-api hillclimb`). A trace is the record of what happened on one case.

**Reading the failures.** In the train traces, the set that may be read while iterating, the developer finds one dramatic failure with a unique cause and a duller pattern across many cases: a search tool goes unused when it is needed.

**Candidate A** restructures the prompt around the dramatic case. It is dropped, since overgeneralizing from one failure is the most common route to a lower score.

**Candidate B** is a small fix for that single case. Its best possible gain sits within the eval's noise floor, so the result would be decided largely by chance and the pass would yield no information. It is dropped too.

**Candidate C** addresses the widespread pattern. The change note cites the traces that show it, and the prompt edit describes the behavior wanted without pasting in text from the failing cases. Its scope matches how many cases are affected. This one runs.

**De-fluffing.** As in every round, the developer removes vague, unfalsifiable advice from the prompt. Left alone, such lines accumulate, cost tokens and weaken the instructions that count.

**Judging the result.** The score rises. Before crediting Candidate C, the developer looks for the mechanism: did the search tool engage more often, and which specific traces flipped? If both point to the edit, the gain is explained. If neither does, the rise is as likely noise or a measurement artifact as a real improvement, and it should be distrusted.